Choosing `claude-opus-5-6` as the model for a Claude Managed Agents agent in Go involves one level of nesting. The identifier is not assigned straight to `Model`; it sits in the `ID` field of a config struct. When calling `client.Beta.Agents.New` in the Anthropic Go SDK, that struct is `anthropic.BetaManagedAgentsModelConfigParams`, written inside `anthropic.BetaAgentNewParams` like this:

```go
Model: anthropic.BetaManagedAgentsModelConfigParams{ID: "claude-opus-5-6"},
```